**Briefing: Testing and Refining a Claude Skill**

Anthropic's November 19, 2025 guide to creating Skills, which are custom instructions for Claude written in a SKILL.md file, recommends testing each skill with realistic scenarios before deployment.

**The test matrix.** Three scenarios should be covered. Normal operations are typical requests that the skill should handle perfectly, such as "analyze Microsoft's latest earnings" for a financial analysis skill. Edge cases are incomplete or unusual inputs, where the skill should either produce degraded but useful output or explain what is needed to proceed. Out-of-scope requests seem related but should leave the skill dormant.

**Deeper validation.** Triggering tests check whether the skill activates when expected, using both explicit requests ("use the financial datapack skill to analyze this company") and natural ones ("help me understand this company's financials"). They also confirm that the skill stays inactive when it is irrelevant. Functional tests cover output consistency across runs with similar inputs, usability for someone unfamiliar with the domain, and whether documented examples match actual behavior.

**The role of the description.** The guide calls the description field the most critical component because it determines when a skill activates. A strong one is written from Claude's perspective and balances specific capabilities, clear triggers, relevant context and boundaries. The guide's PDF example ends with a boundary: "Not for simple PDF viewing or basic conversions."

**After deployment.** Authors should monitor real-world performance and iterate. Inconsistent triggering calls for refining the description, while unexpected variation in outputs calls for clarifying the instructions.